**Import configuration… in the Enterprise Admin Console**

**Import configuration…** is the button at **Organization settings > Desktop 3P > Connection** that loads a Claude Desktop configuration into the Enterprise Admin Console. After clicking it, the administrator chooses the file or pastes its text, then reviews the changes along with a list of values the console can't store, such as API keys and bootstrap keys. If the file's connection can't be stored, the saved connection stays. The last steps are confirming that the file's request headers hold no secret and clicking **Replace configuration**.